After a few minutes of explaining your tag scheme and accepted spikes to Claude Cowork, you can keep those rules for later cloud cost reviews. Saving the work as a skill of your own does this. The following prompt creates one named `/cost-anomalies`:

```
Make what we've done in this task so far into a skill called /cost-anomalies.
```

Look over what Claude produced. If Claude has not saved it yet, save it yourself.